**A clean startup, then an error on the first question**

A ski resort operator moved the model calls of its trip-planning agent to Amazon Bedrock by setting `inference.provider` to `bedrock` on a self-hosted Claude Managed Agents server. The deploy script declared success after the restart, but the first guest conversation ended in an error.

The script had looked for this line in the server log, which is the right check after changing the provider and restarting the servers:

```text
level=INFO msg="upstream credential resolved" provider=bedrock
```

The line says that the server found a credential for the provider. It does not prove that your account has a particular model enabled. A missing model shows up only as a `session.error` on the first turn that uses it. A fuller check therefore has two parts: find the log line, then run a turn with each model that your agents name.